**"This tool is not enabled for your role. Contact your administrator."**

This message shows beside a grayed-out tool in a Claude Enterprise member's connector settings. It means the connector is still visible to the member but that individual tool is blocked. When an entire connector is blocked for the member's custom role, the sign is different: the connector is absent from their connector menu. For members whose role is "Custom," both are outcomes of the "Blocked" permission level for connectors and tools.